**What a scroll request from Claude looks like**

*First time writing action handlers for computer use. What exactly do I receive when Claude wants to scroll a window?*

With `computer_toolset_20260801` on the Claude API, you get a `tool_use` block whose `name` is `scroll` and whose `toolset_name` is `computer`:

```json
{
  "type": "tool_use",
  "id": "toolu_01Yc5h8UmZ2xNv4qA7bP9fRd",
  "name": "scroll",
  "toolset_name": "computer",
  "input": {
    "coordinate": [500, 400],
    "scroll_direction": "down",
    "scroll_amount": 3
  }
}
```

This call asks you to scroll down by three wheel clicks at position `[500, 400]`, measured in screenshot pixels. `scroll_amount` counts scroll-wheel clicks, and `scroll_direction` is `"up"`, `"down"`, `"left"` or `"right"`. The input has no `action` field, since the block's `name` identifies the action. When `coordinate` is missing, scroll at the current cursor position.